**Q: If I put an `inference_geo` in a per-session model override in Claude Managed Agents, is it honored or ignored? And when would I find out that the value isn't permitted?**

It is honored. An `inference_geo` inside the `model` object of an `agent_with_overrides` override (the session-create form that replaces parts of an agent's configuration for one session) takes effect for that session. The value is validated against the workspace's `allowed_inference_geos` at session create, so the check happens when you create the session.

Watch the opposite case too. Sending a `model` override with no `inference_geo` does not fall back to the agent's pin. The override replaces the agent's `model` object in full, which clears the pin, and the session follows the workspace's default inference geo.